`text_delta()` acts as a filter inside the event loop of the Claude API Rust SDK. A text delta is a piece of streamed text carried by an event. The block under `if let Some(text) = event.text_delta()` runs only when the current event has one, with the piece bound to `text`. Any other stream event skips the block, and the loop continues to the next event.

```rust
while let Some(event) = stream.try_next().await? {
    if let Some(text) = event.text_delta() {
        print!("{text}");
    }
}
```